**Goony: A Weekly Planner Plugin for Claude**

Goony is a weekly planner offered as a plugin in the Claude marketplace, where it is installed through an "Add to Claude" button. Its listing describes it as a way to plan a whole week directly from a chat with Claude, covering classes, deadlines, the gym, work shifts and plans with friends.

Planning starts with an informal message. According to the listing, the user tells Claude what the week looks like, phrased the way they would text a friend, and Goony builds the plan from that description. The listing names three steps in that work. Goony adds the user's tasks and fixed events. It splits big assignments into study sessions. It then fits those sessions around classes, work shifts, the gym and plans with friends.

The plan is not limited to the conversation in which it was made. Everything also shows up on the website goonyai.com, which can be viewed on a phone or a laptop.

The plugin provides 14 tools, listed alphabetically:

1. `add_fixed_events`
2. `add_tasks`
3. `complete`
4. `explain_block`
5. `find_items`
6. `get_changes`
7. `get_context`
8. `get_plan`
9. `list_tasks`
10. `manage_categories`
11. `move_block`
12. `pin_block`
13. `update_settings`
14. `update_task`

The first two names, `add_fixed_events` and `add_tasks`, match the two kinds of item that the listing says Goony adds when it builds a week: fixed events and tasks.